A consultant writes all her project proposals in Markdown, a plain-text format with simple marks for headings and lists. Her clients expect a PDF, and she also wants her documents uploaded to the service she uses for signatures.

Two tools in the Lumin extension, listed in the Claude marketplace, deal with documents and cover both needs. `lumin_markdown2pdf` converts Markdown into PDF, which takes her proposal from the format she writes in to the format her clients read. Lumin's listing says the conversion produces "high-quality PDFs in seconds," a description of quality and speed that comes from the listing itself. The second tool, `upload_file_to_lumin`, uploads documents to Lumin on demand, which lets her put a proposal there when it is ready.